Between five and ten resolved incidents form the test set for a team's draft triage playbooks in Anthropic's oncall-kit, an unmaintained reference implementation. They are chosen from incidents that the Phase 1 mining step did not use, or, for a team with thin history, from the most recent ones, with that substitution openly stated. Coverage should reach across failure classes and take in incidents severe enough to page someone. A team with no page-severity incidents gets a results file declaring the paging dimension untested. These rules open Phase 3, Validate, of the kit's `oncall-setup` skill.